# Decision Guide: Zapier, RPA or a Scheduled Export

When none of the top four paths in the Claude for Manufacturing access ladder works for a plant system, three remain: Tier 5, a Zapier or iPaaS (integration platform) bridge; Tier 6, screen-level automation (RPA); and Tier 7, a scheduled export contract. The ladder belongs to the custom-connector skill of Anthropic's plugin, and the choice turns mainly on the shape of the data.

**If the need is an event,** such as "a work order was created" or "a quality hold was raised," use Tier 5. Data is polled and arrives within minutes, build cost is low, and upkeep is shared between Zapier and whoever built the connection. Expect only the exposed triggers and actions, a per-task cost and one more vendor in the data path. The skill delivers a Zap specification covering trigger, filter, action, field mapping and destination, together with a cost estimate at the customer's volume; the customer builds it in Zapier's UI.

**If the need is bulk or historical data,** pass over Tiers 5 and 6 and go directly to Tier 7. This is the ladder's one deliberate crossover. The skill calls moving three months of production history through Zapier slow, expensive and pointless when a nightly CSV does it properly. An export is cheap to build, is as fresh as its cadence and is maintained by the customer's IT, but it is not real-time and can silently stop running. The skill writes the full export specification (fields, types, format, cadence, naming, landing path), and the customer's IT builds the export from it.

**If RPA is proposed,** the skill's deliverable is a recommendation against it, with specific reasons. Its freshness varies, it costs a lot to build, it demands constant maintenance, it is fragile, and vendor terms often prohibit it.